# Bug ticket: streaming agent waits on a tool block that never closes

**Component:** TypeScript agent on the Claude API, streaming, with strict tools (`strict: true`, which holds a tool's input to its schema) and a model later than Claude 5.5.

**Report.** The interface showed two tool calls. The first was complete, and the second stayed half-filled after the stream finished.

**Finding.** The `message_delta` event carried the stop reason `schema_enforcement_failed`, with `stop_details` equal to `null`. This stop reason can mark the rare response that doesn't match its schema. On a stream, the block of a mismatched strict tool call can stay open, and our code was waiting for it to close. The final message from a TypeScript or Python stream helper can likewise end in a `tool_use` block with incomplete `input`.

**Was the first call safe to run?** No. The mismatched call and all later calls are left out, while earlier ones can stay, but the whole response has to be discarded. The SDK tool runner in TypeScript and Python doesn't run the calls that stay, apart from some exceptions.

**Fix list.**

1. Run tools only when the stop reason is `tool_use`.
2. Catch `AnthropicError` (`pydantic.ValidationError` in Python). A stream helper with an output format raises it when the JSON is cut short, and a tool runner with an output format can too. The error doesn't name the stop reason.
3. Add a branch for message threads. There, a stream that has already sent part of a strict tool call ends with an `error` event. The failed response can stay in the thread, so the retry goes in a new create request that starts a new thread without it.